The Claude Code Migration Kit README includes a warning about cost and rate limits: a production-scale port can consume billions of input tokens inside two weeks. It adds that "The process works at any rate limit — the calendar doesn't." A team working at standard API limits should expect to go through the same steps, but over a longer stretch of wall-clock time.